# Comparing budget scenarios in a chat with Claude

Scenario planning means laying out several possible futures for a budget and comparing them. In a spreadsheet the work is more tedious than difficult: open the file, clone the tab, adjust the numbers, and compare. A chat in the Claude app offers a faster route when the question is which future hurts most, for instance shortly before a board call. The user types the budget split and the thing that might change, and Claude draws the scenarios as stacked bar charts next to each other.

**Input.** No file is needed. The figures written in the prompt supply all the context, and one total plus a percentage breakdown of the main categories is sufficient. Approximate figures work, since the chart compares shapes and is not itself a budget.

**Two views.** A toggle at the top of the chart switches between dollar amounts and percentage splits, and each view answers its own question. Dollars reveal what gets smaller. Percentages reveal whether the balance among categories shifts or whether the organization simply shrinks in proportion.

**Flags and notes.** Any category that drops is flagged on the chart, so a cut is visible before the user clicks anything. Clicking a scenario opens a single sentence beneath the chart that explains what the numbers would mean for operations.

**Scope.** Budgets are only one use. A staffing plan, a program expansion, or any other question that involves weighing several futures can be handled with the same kind of side-by-side request.